Phase 3 of the `/feature-dev` command in the Feature Development Plugin (anthropics/claude-plugins-official) is Clarifying Questions, and it carries this warning: "**CRITICAL**: This is one of the most important phases. DO NOT SKIP." Claude is told to review the codebase findings and the original request, then identify underspecified aspects: edge cases, error handling, integration points, scope boundaries, design preferences, backward compatibility and performance needs. It presents all questions to the user in a clear, organized list and waits for answers before moving to architecture design.